A backend developer and his team have just settled a long argument: database columns will use snake case from now on. He wants that choice kept so that it is available in later work with Claude.

The remember skill in the CoSens plugin, listed in the Claude marketplace, handles this. It tells Claude to save preferences, decisions, conventions and summaries to cosens with the `memory_write` tool. Two conditions limit what qualifies: the item must be short, and it must be confirmed-durable, meaning confirmed as something lasting. A settled naming convention stated in one sentence meets both. An idea the team is still debating has not been confirmed, and a long design file is not short. For authorized long files, CoSens has a separate skill, document, which uses `document_upload`.